`ANTHROPIC_IDENTITY_TOKEN_FILE` points to the file where spiffe-helper writes an Idira Secure Workload Access JWT-SVID, the SPIFFE identity token exchanged for Claude API access through Workload Identity Federation. Pass that file to `jq`, where the workload runs, to print the token's issuer, subject, audience and lifetime locally:

```bash
jq -rR 'split(".")[1] | gsub("-";"+") | gsub("_";"/") | @base64d | fromjson
 | {iss, sub, aud, lifetime: (.exp - .iat)}' "$ANTHROPIC_IDENTITY_TOKEN_FILE"
```

The token is a live credential and does not belong in a web-based decoder.